**Worked Example: From Spreadsheet to Shared App with Macaly Cloud**

Suppose a small team tracks its bookings in a spreadsheet and wants a web app that everyone can use together. Macaly Cloud, a plugin in the Claude marketplace, is described in its listing as able to turn a spreadsheet or business process into that kind of app.

The starting point is a plain request to Claude. The listing offers this wording:

> "Turn this spreadsheet into a shared app for my team."

Macaly Cloud gives Claude a connection to the hosting, databases and tools that a web app requires. From the user's description, Claude can create the app, save its data in a database, and publish it at a shareable URL.

The bookings would live in a persistent database, meaning one whose contents remain after a visitor leaves. Bookings are among the kinds of data that the listing names, along with customer records, form submissions and inventory. The team can also add user accounts and sign-in and let people submit and update information, with that data staying available across visits.

While the app is being built, the user can preview it. Once it is ready, the user can publish it online and connect their own domain.

Changes can come later. If the team wants to adjust the app after it is published, the listing describes two routes: return to Claude and update the existing project, or continue working in Macaly's visual editor.